Enterprise-managed authorization in Claude lets admins provision MCP connectors through their organization's identity provider. IT therefore controls connector access in a system that it already runs. Okta is the first identity provider supported: Anthropic's changelog entry for the feature's general availability says that IT controls access "in the system it already runs, starting with Okta."